If you are on a Team or Enterprise plan and can't continue a local Claude Code session from your phone, check whether an Owner has switched on a toggle in Claude Code admin settings. The toggle is for Remote Control, and on those two plans it has to be enabled first. Pro, Max, and Ultra plans also include the feature. Someone who uses Claude Code with an API key can't use it, since that form of access is unsupported.